No decision about at-rest storage location faces a team that uses the Anthropic-managed Claude offering on Google Cloud. All workspaces on Claude Models on Google Cloud (Anthropic managed) come with the value `"us"` for stored data and for endpoint processing like image transcoding. The setting behind this is workspace geo, one of the two Claude data residency controls, and this platform provides no way to configure it, so its field is absent from the Claude Console.